**What happens to past entries when a new event type is added?**

Nothing happens to them. In the beta transparency log for Access Transparency on the Claude Platform, an entry written earlier retains its bytes, its hash, and its schema permanently. A verifier should therefore be ready to meet, for example, both `0x01` and `0x02` entries in the same organization's log. Additions such as a new event type or a new field, and any change to the rules, are delivered by a different route: they ship under a new version byte at the start of the leaf entry.